Earlier thinking blocks can disappear from a Claude API conversation when the end-customer attribution changes midway. The API may drop those blocks, leaving later answers without the prior reasoning. The trigger is a change of user profile ID, in either direction, that involves a profile whose `access_type` is `passthrough`, the type for companies buying API access from you. Sending that one ID throughout the conversation avoids the switch.